Marisol runs the technical side of a two-person startup that sells booking software to yoga studios. She had been opening Claude Code only when she needed a function written, then closing it and handling planning, releases and upkeep alone. With a new product about to begin, she wondered whether she needed separate help for everything that surrounds the code.

Claude Code fits the whole job, because it is designed as a coding partner for an entire project lifecycle and is not limited to writing code. It can help at every step of software development, from initial setup through deployment and maintenance. That lifecycle runs through five stages: Discover, Design, Build, Deploy, and Support and Scale. Marisol can bring Claude Code in while she is still exploring and designing the product, keep it through building and deploying, and continue with it once the studios are live and need support.